**How to find what changed in a Claude Tag domain entry**

This procedure uses the Activity Feed events that Claude Tag records while the Compliance API is on. The Claude Tag API is in beta, for Claude Enterprise organizations only. A domain entry appears in event names as a "proxy rule".

1. **Find the event for the change.** An edit to a domain entry is recorded as `ccr_agent_proxy_rule_updated`. Its fields tell you how the entry stood after the edit.

2. **Note its `rule_id`.** This value ties together the events for one entry.

3. **Locate the preceding event with that `rule_id`.** It can be an earlier `ccr_agent_proxy_rule_updated` event or the `ccr_agent_proxy_rule_created` event from when the entry was added.

4. **Check the truncation flags in both events.** `hosts_truncated` is `true` when a long host list was cut, and `ports_truncated` is `true` when a long port list was cut. A host or port missing from a cut list may still belong to the entry, so don't report it as removed.

5. **Compare the two events field by field.** Look at `hosts`, `ports`, `methods`, `action` and `path_pattern_count`. For paths, the event gives only `path_pattern_count`, which is how many path patterns the entry has. A move from 2 to 3 tells you that the total grew by one, but not what any pattern says.

6. **Read the entry when paths matter.** Rewording a path pattern leaves no visible difference between events. Read the domain entry itself for the text that applies now.

The feed records nothing for changes made before the Compliance API was first turned on or while it was off, so the preceding event may be missing or may predate an unrecorded edit.